**How to create the webhook-demo agent and environment in claude-quickstarts**

Use these steps before deploying any of the webhook-started providers in the anthropics/claude-quickstarts repository: `cloudflare-containers/`, `cloudflare-worker/`, `daytona/`, `modal/` or `vercel/`. They share one demo agent and one self-hosted environment, both declared in `managed-agents/self-hosted-sandboxes/webhook-demo/`.

1. Check your tools. You need the `ant` CLI at version 2.0 or later, and `jq`.

2. Work from the `webhook-demo/` directory itself, and avoid its parent, `self-hosted-sandboxes/`. The `ant apply` command walks the directory it is given. Run from the parent, it would also create the agents and environments that the `docker/`, `docker-memory/`, `archil/` and `openshell/` demos declare.

3. Create the two resources. The command shows its plan, creates the agent and the environment once you approve, and records their IDs in a lockfile called `claude-lock.json`.

```sh
ant apply .
```

4. Read the environment ID out of the lockfile. This is the `env_...` value that a provider needs.

```sh
jq -r '.resources["./environments/webhook-demo.yaml"].id' claude-lock.json
```

5. Open the README of the provider you are deploying, for example the one in `daytona/` or `vercel/`. Each provider's README tells you where the `env_...` ID goes and how to start a test session.